A hard-delete through a Compliance API `DELETE` endpoint is permanent. The content is not retained, no recovery window follows, and the caller of the endpoint controls when this happens. Any workflow that might issue a hard-delete, such as one enforcing data loss prevention rules, should retrieve the target content and archive it first.